Priya, a marketing analyst for a furniture retailer, is asked whether photo posts or link posts do better on the company's Facebook Page. She notices a snag: some posts have been live for three weeks and others for two days, so raw totals would favor the older ones. A skill in the Facebook Posts Skills - Automations.app plugin, found in the Claude marketplace, is designed for this kind of question. Named `facebook-post-format-performance-review`, it compares organic Facebook Page post formats and themes fairly, according to the plugin's listing, using matched observation age and explicitly scoped outcomes. Matched observation age speaks to Priya's three-weeks-versus-two-days problem, and scoped outcomes make clear which results are being compared. The review covers organic Page posts only, not Ads, Reels or publishing, so the retailer's Reels stay out of her comparison.